`deployment_run.started` opens the webhook sequence for a scheduled run of a Claude Managed Agents deployment (beta). The outcome is reported by `deployment_run.succeeded` if the run created its session, or by `deployment_run.failed` if it did not create one. Both outcome events repeat the `data.id` of the started event, which is the run ID. Manual runs emit no `deployment_run` events.